**Since the worker downloads memory stores to my disk, they're purely local copies, right? Same for skills?**

Neither is local-only. In Claude Managed Agents (beta), memory stores and skills reach Anthropic with both environment types. What differs is how a store arrives at `/mnt/memory/`. In a cloud environment, Anthropic mounts it at that path. In a self-hosted sandbox, it is downloaded to `/mnt/memory/` and synced by the worker, the program you run to carry out tool calls on your machines. What does stay on your worker is the sandbox's files and processes.

Check your platform first: on Claude Platform on AWS and on Claude Models on Google Cloud (Anthropic managed), only sessions in a cloud environment can use memory stores.